**Question:** Which header turns on session budgets, and do I need one of the newest models for them?

**Answer:** Send the beta header `managed-agents-2026-04-01`. You don't need the newest model: session budgets, the hard dollar caps on a session's spend, are in beta on every model through Claude Managed Agents. That beta status holds on three platforms:

- the Claude API
- Claude Platform on AWS
- Claude Models on Google Cloud (Anthropic managed)

Two limits remain. The feature is reached through Managed Agents and isn't available on the Messages API, where task budgets are the alternative. A budget can also only track models with a public list price, so creating a budgeted session that references a model without one returns a 400 error.